Claude Opus 5.6 (`claude-opus-5-6`) is a Covered Model, one of the models that require 30-day data retention unless an organization qualifies to use them under Zero Data Retention (ZDR). An organization with a ZDR arrangement on Claude Platform on AWS should confirm that the arrangement applies to Opus 5.6 before calling it. The Anthropic account representative can say whether the organization qualifies.